**Does an archived Managed Agents session include its outcome evaluations?**

*When I archive a session, can I read how its outcomes were evaluated from the same response?*

You can. The session that Archive Session returns (`POST /v1/sessions/{session_id}/archive`, Managed Agents beta in the Claude API) has an `outcome_evaluations` list. Each entry has the type `outcome_evaluation` and carries `outcome_id` (prefixed `outc_`), `description`, `explanation`, `iteration`, `completed_at` and `result`. The example entry:

```json
{
  "completed_at": "2026-03-15T10:02:31Z",
  "description": "Produce a 2-page summary as summary.md",
  "explanation": "All five sections present with inline citations.",
  "iteration": 0,
  "outcome_id": "outc_011CZkZRSw2kEfs6ncTVmjxP",
  "result": "satisfied",
  "type": "outcome_evaluation"
}
```

Look at `result` for the verdict, which is `satisfied` here.